Claude Models on Google Cloud comes in two offerings, and they differ in which beta headers enable fallback credit, the Messages API beta that makes retrying a refused request on another model cheaper. The Anthropic managed offering accepts `fallback-credit-2026-07-01`, `fallback-credit-2026-06-01`, `server-side-fallback-2026-07-01` or `server-side-fallback-2026-06-01`. The Google managed offering lists only the first two, `fallback-credit-2026-07-01` and `fallback-credit-2026-06-01`.